Keeping `@Image1` references, several `--reference-image` flags and `--reference-audio` voice continuity available from the start is why the `quickdesign` skill for Claude picks one default video model. For UGC, talking-avatar, promo, explainer and multi-scene jobs of any length or segment count, that model is `seedance-2.0-r2v` (reference-to-video), which the skill says handles 4-15s single shots as well as multi-segment work. A short script does not justify dropping to `seedance-2.0-i2v`. Only two things change the default: an explicit user request like "use Sora 2", or R2V missing from the registry.